**Q: I was going to write "be more thorough" and "run less often" in our REVIEW.md. Is that how you control those things in Code Review?**

Those two controls live elsewhere. In Claude Code's Code Review, how thorough reviews are and when they run are settings that an Owner changes. Ask an Owner to adjust the review level to change thoroughness, or the **Review runs** setting to change when reviews happen.

`REVIEW.md`, the review-only instruction file at your repository root, serves a different purpose. Use it to say what your team wants flagged, at what severity, and what to skip. Redefining which findings count as Important or excluding generated files goes in `REVIEW.md`, while depth and timing are requests for an Owner.